Since version 2.9.0, removing a login from the Anthropic CLI (`ant`) also sends its tokens out for revocation. They go to the profile's saved `base_url`, falling back to `ANTHROPIC_BASE_URL`, which may name a gateway or proxy that would then receive them. Drop the variable for the call:

```sh
env -u ANTHROPIC_BASE_URL ant auth logout
```

In PowerShell, which has no `env` command, use `$env:ANTHROPIC_BASE_URL = $null; ant auth logout` in a fresh window, as the variable stays cleared there. By default `ant auth logout` deletes the active profile's tokens; adding `--all` deletes every profile.